Go 1.25+ is the version requirement to check before wiring a Go service to the Claude API with Anthropic's library. With a suitable toolchain in place, running `go get github.com/anthropics/anthropic-sdk-go/v2` fetches the dependency. The same path goes in the import statement, and the code then refers to the package as `anthropic`. The library installed this way is the Anthropic Go SDK.

```go
package main

import "github.com/anthropics/anthropic-sdk-go/v2"

func main() {
	client := anthropic.NewClient()
	_ = client
}
```